An estimator at a machine shop has a shared drive full of paperwork and does not want to dig out records that the plant's NetSuite system already holds. The `onboarding` skill of the Claude for Manufacturing plugin deals with this in Step 2, bulk document intake. That step runs only after Step 1 has established which connectors are live, so the request list never asks for something a live connector already covers. The skill tells Claude to name the exact documents it wants, in groups, and to tag each line that a live connector covers, like this: `(skip — NetSuite is connected)`. The estimator can skip the step and come back later with "here's more", since it is re-runnable. The document list, the routing table and the rules for mining each kind of file are in `reference/document-intake.md`.